**Q: I went back to a chat from a while ago and asked Claude to upload a file to my connected app. It can't. What should I try first?**

Update, then start fresh. Install the latest version of the Claude app, or of Claude Code if that's what you're using, and begin a new chat or session. Some chats, including many older ones, can't send or save files through connectors.

File transfers with connectors are also still in beta. They're rolling out gradually on Pro, Max, and Ultra plans, and on Team and Enterprise plans they stay off until an owner turns them on.